**Online retailer here. Where do returns, cancellations and password resets go in an intent taxonomy for Claude ticket routing?**

In Anthropic's example intent categories, each of the three lands in a different group:

* **Order-related** holds returns and exchanges, along with order status inquiries, shipping information and order modifications.
* **Service request** holds service cancellation, along with installation assistance, upgrade requests and maintenance scheduling.
* **Account management** holds password reset, along with account access issues, billing inquiries and subscription changes.

An intent category is a label for what the customer is trying to get done. These groupings are examples and not a required scheme. Whatever set you adopt, define it clearly, because Claude's ability to route tickets effectively is directly proportional to how well-defined your categories are.